Self-hosted workers in Claude Managed Agents (beta) belong on infrastructure that you operate, and running one there is how its Claude API calls leave a `limited` cloud sandbox. A catch-all rule covers what remains of the calls to move. If a call doesn't come from a worker, doesn't pass work between agents and returns nothing the agent needs during the session, make it from your own machine, CI or servers. Calls that save vault credentials fall under this rule.